Two ways of handling a customer's STEP file in the claude-for-manufacturing plugin are marked unverified by the geometry estimate contract: importing it through the connector, and reading it as text without CAD. Both concern lines that come with a STEP or other 3D file and no drawing, where the file is imported and read rather than a model generated, with `origin` set to `customer_step` or `hand_entered`. Add a drawing and the line becomes C2; without one, its `geometry_path` is C1.